**Q: Compaction, clearing, memory: which is cheapest to run?**

Tool-result clearing. Among these three context-engineering primitives, all of which have first-party Claude API support, clearing is the cheapest because it has no inference cost. It is a mechanical edit to the message list: old `tool_result` blocks are swapped for a short placeholder while the `tool_use` blocks that record the calls remain.

Compaction works differently, replacing older conversation with a model-generated summary. Memory has the agent write notes to persistent external storage for use across tasks and sessions.

Cheapest doesn't mean it fits every workload. Clearing suits context filled with re-fetchable tool output such as file reads or search results. When the bloat is dialogue and reasoning that can't be fetched again, compaction is the right choice.